**Setup Questions About the Go LSP (gopls) Plugin for Claude Code**

*What does the plugin add to Claude Code?*

It adds gopls, which is the official language server for Go. Go LSP (gopls) is listed in the Claude plugin marketplace with the description "Go language server for code intelligence and refactoring," and its purpose is to integrate gopls into Claude Code for Go development.

*Does the language server have to be switched on by hand?*

No. Activation is automatic once the plugin has been installed. Installation is the condition: after that step, the language server activates by itself for Go files.

*Which files trigger the activation?*

The language server activates for `.go` files. That is the one file type the listing names for automatic activation.

*Does it work with Go modules?*

Yes. Go modules are one of three modes that the plugin supports.

*What about a workspace that holds more than one module?*

Multi-module workspaces are supported as well, so the plugin is not limited to projects made of a single module.

*Is GOPATH covered?*

It is. GOPATH mode completes the list, which in full reads Go modules, multi-module workspaces and GOPATH. A developer whose Go code uses any of these three arrangements is working in a mode that Go LSP (gopls) supports.